**The project file that kept growing**

Over six months, Ngozi's team added a paragraph to their Claude Code project instructions whenever something came up. The file now runs to about 450 lines, including endpoint tables and separate guidance for the frontend and backend folders.

That file is CLAUDE.md, the persistent context Claude Code loads every session. The rule of thumb is to keep it under 200 lines. When it keeps growing, there are two outlets: move reference content into skills, which load on demand, or split the file into `.claude/rules/` files, which can be scoped to file paths.

Ngozi moves the endpoint tables into a skill, because Claude needs them only sometimes. She splits the frontend and backend guidance into files under `.claude/rules/`. The core conventions and build commands stay in CLAUDE.md, which now falls below 200 lines.